**An older session has no file transfer after the Kubernetes chart upgrade**

Suppose a session on self-hosted Claude Managed Agents was given its Kubernetes sandbox before you enabled the extra container that moves files, and files still aren't copied in or out for it. This is expected behavior: a session whose sandbox already existed doesn't gain the capability. The way to get file copying, part of the preview Files API, is to begin a new session after the feature is on.